**Inspecting small text on the desktop**

File names in a sidebar or text in a status bar may be illegible in a downscaled screenshot. Claude's computer use toolset (`computer_toolset_20260801`) has an action for viewing just that rectangle at full resolution. The request names two opposite corners of the rectangle:

```json
"input": {"region": [100, 200, 400, 350]}
```

It arrives in a `tool_use` block with `"toolset_name": "computer"`, and later coordinates still refer to the full screenshot, never the enlarged image. The member behind it appears in the block as `"name": "zoom"`.